A Compliance API integration rests on three design decisions. First, choose a pattern for consuming the feed of events. Second, plan how those events will be correlated in your SIEM (security information and event management system). Third, decide on a retention approach. Beyond that design work, Anthropic's Compliance API can also bring changes on the Security posture page into your SIEM and other security tools.